**Short-answer exam: Claude Platform basics, with model answers**

**1. A developer wants terser replies from `claude-opus-5-6` and plans to adjust `top_p`. What do you advise?**
Leave `top_p` out of the Messages API request, and `temperature` and `top_k` with it. Ask for brevity in the prompt, because prompting is the way to guide Claude's output.

**2. Match each project to a product: (a) a custom agent loop whose steps the team wants to control closely; (b) a long task that runs asynchronously.**
Project (a) fits the Messages API, which offers direct model prompting access and fine-grained control. Project (b) fits Claude Managed Agents, a pre-built, configurable agent harness that runs in managed infrastructure.

**3. Name the Claude 4-series models that the Messages API supports.**
There are six. Four are Opus models: `claude-opus-4-5-20251101`, `claude-opus-4-6`, `claude-opus-4-7` and `claude-opus-4-8`. The other two are `claude-sonnet-4-6` and `claude-haiku-4-5-20251001`.

**4. Message threads (beta) let the Messages API keep a conversation between requests. Give the two time limits, and say what each is measured from.**
Plan for expiry 5 minutes after the last response that the API stored. Separately, every thread is deleted by the API no more than 1 hour after its last use. An answer that gives only the hour earns half marks, since the shorter figure is the one to plan around.

**5. Is the Messages API eligible for zero data retention (ZDR)?**
Yes, for standard API calls that generate Claude responses. A complete answer adds the qualification that restrictions apply to Covered Models.